**Leaving a long job running after you quit the app**

At 5:40 on a Friday, Dana wants Claude to begin a large dependency upgrade, but her train leaves at six and she has to close everything before then. In the past she has left her laptop open on her desk over the weekend.

A **Cloud** environment in the Code tab of Claude Desktop fits this case. The Code tab is Claude Code within the desktop app, and a session's environment determines where Claude executes. Cloud sessions run on Anthropic-managed infrastructure by default, rather than on Dana's laptop, and they continue even if she closes the app.

To start one, she opens the environment selector before sending her first message and picks a cloud environment. A cloud session asks her to select repositories instead of a project folder. She describes the upgrade, sends the message, and quits Claude Desktop while the session carries on.